Confirming an appointment, asking a client for documents, or sending a short "we filed it" update are routine pieces of correspondence that the Claude marketplace plugin Legal Clinic produces from templates. This work uses plain language, includes required elements and comes with supervision routing. The skill that handles it is `client-letter`, and it is not meant for substantive advice.